# How to upload a plugin to Claude Tag without a GitHub sync

Claude Tag, where Claude works in an organization's Slack channels, learns tools and processes from skills. A skill is a set of instructions, and a plugin bundles one or more skills. Admins can sync plugins from a GitHub repository, or they can upload a plugin as an archive by following these steps.

**1. Package the plugin.** The archive has to be a Claude Code plugin, saved as a `.zip` or `.plugin` file of up to 200 MB. Three layouts are accepted. The first has the manifest at the archive root and gives each skill its own folder:

```text
.claude-plugin/plugin.json
skills/<name>/SKILL.md
```

The second places that same structure inside a single top-level folder. The third is for a single skill: a `SKILL.md` at the top level whose frontmatter declares the plugin's components.

**2. Upload it.** Go to **Organization settings > Plugins & skills**, click **Add**, and choose **Upload a plugin**. The path differs if your organization settings list **Policy** as its own page. In that case, open **Plugins**, click **Add plugins**, and choose **Upload a file**.

**3. Attach it.** The upload puts the plugin in your organization's catalog and attaches it nowhere, so channels can't use it yet. There are two ways to make it available:

- Open a bundle's page, select **Add**, then **Plugin**, and pick the plugin. Bundles are on the **Bundles** tab under **Claude's access**, and a bundle's plugins apply wherever the bundle applies.
- Add it for all of Slack from the **Skills and plugins** tab under **Claude's access**.